**Q: I see "self-hosted" attached to two different things in Claude Managed Agents. Is that one feature with two names?**

They are separate offerings with different scope. A self-hosted sandbox is an environment option: when you configure where sessions execute, you pick a sandbox on your own infrastructure instead of an Anthropic-managed cloud sandbox. Self-hosted Claude Managed Agents goes further and places the whole Managed Agents service on your own infrastructure. A quick test is to ask what is moving. If it is only the place where sessions run, that is a self-hosted sandbox. If it is the entire service, that is self-hosted Claude Managed Agents. Claude Managed Agents is currently in beta.